**Claude apps gateway replicas** each send at most 256 requests upstream at once, where a replica is one running copy of the gateway. Claude Code 2.1.274 made this limit visible in two ways. The gateway gives a warning when a replica has more requests open than the 256 it sends upstream, and a log line written at startup shows the limit.